A freight forwarder's document assistant was prototyped on the Claude API, and the company is now deciding which cloud to run it on. The prototype uploads tariff schedules once and refers to them by ID, so the developer needs to know where that pattern carries over. The feature is the Files API, which stores a file with Anthropic and returns a `file_id` for later requests. Its status is stable on four platforms:

- Claude API
- Claude Platform on AWS
- Claude Models on Google Cloud (Anthropic managed)
- Microsoft Foundry (hosted on Anthropic)

The qualifiers in parentheses are part of the listing: the Google Cloud entry is the Anthropic-managed offering, and the Foundry entry is the one hosted on Anthropic. On the AWS and Google Cloud platforms, the cloud provider's IAM controls access to workspaces, which is where uploaded files are shared.